**Reading a session log: four failed editor calls and their replies**

Suppose a user of an assistant built on `claude-opus-5-6` types "Review my helper file". The assistant exposes the text editor tool (`str_replace_based_edit_tool`, type `text_editor_20250728`), whose commands the application carries out on local files. The invented log below lists four calls that failed, each with the text that the application returned in a `tool_result` block marked `"is_error": true`.

| Command | What the application found | Text returned |
| --- | --- | --- |
| `view` on `helpers.py` | No such file | "Error: File not found" |
| `str_replace` | `old_str` occurs in three places | "Error: Found 3 matches for replacement text. Please provide more context to make a unique match." |
| `str_replace` | `old_str` occurs nowhere | "Error: No match found for replacement. Please check your text and try again." |
| `str_replace` | The write is not permitted | "Error: Permission denied. Cannot write to file." |

Rows one and four concern access to the file. The not-found message suits any attempt to view or modify a file that does not exist, while a permission message is due when creating, reading or modifying a file is blocked.

Rows two and three concern the text to be replaced. The reply for several matches gives the count and requests more context, and the reply for zero matches asks for the text to be checked and the call retried.

The prompt itself could also be better. It gave no path, and paths should be stated clearly whenever a task involves multiple files or files in different directories. A stronger request reads: "Can you check my utils/helpers.py file for any performance issues?"